# How to shrink an image before sending it to the Claude API, and check the saving

On the Claude API an image is tokenized by pixel area, at roughly one token per 28×28 patch, so a larger photo costs more even when it carries no extra useful detail. This procedure uses Python, Pillow and the Anthropic Python SDK. `MODEL` holds your model ID.

**Step 1: make a smaller copy.** Copy the image so the original stays intact, then fit it inside 1280×720.

```python
import base64, io
import anthropic
from PIL import Image

client = anthropic.Anthropic()

photo = Image.open("assets/damage_photo.jpg")
thumb = photo.copy()
thumb.thumbnail((1280, 720))
```

**Step 2: count tokens for both versions.** The token counting endpoint reports a request's exact input token count without running inference.

```python
def image_tokens(img):
    buf = io.BytesIO()
    img.save(buf, format="JPEG")
    return client.messages.count_tokens(
        model=MODEL,
        messages=[{
            "role": "user",
            "content": [
                {"type": "image", "source": {
                    "type": "base64",
                    "media_type": "image/jpeg",
                    "data": base64.standard_b64encode(buf.getvalue()).decode(),
                }},
                {"type": "text", "text": "Describe the visible damage."},
            ],
        }],
    ).input_tokens

print(image_tokens(photo), image_tokens(thumb))
```

**Step 3: compare.** The Claude Cookbook guide "Cost Optimization on the Claude API", published August 9, 2026, ran this on a car-damage claim photo. The native 2048x1536 image measured 4,088 tokens. After `thumbnail((1280, 720))` it came out at 960x720 and measured 928 tokens.

**Step 4: use the count as a gate.** Because counting happens before any inference, the same call lets an application truncate or reject an oversize payload before paying to process it. Pick the lowest resolution at which your task still works.